**Q: Nobody actually expects me to disclose that I used Claude at work, right? There's no agreed rule about it.**

You are right that the norms are unsettled, but the conclusion doesn't follow. AI use in professional work is becoming common, and the norms around disclosing it are still forming. In many fields, though, transparency about AI involvement is increasingly expected or required. That holds especially in regulated industries such as life sciences, finance, and education. One way to provide this transparency is an AI diligence statement, which acknowledges the role that an AI tool such as Claude played in the work and commits you to taking responsibility for the final output.